A data analyst named Yusuf built an agent that queries spreadsheets through tools. His script condenses old turns into a plain user message, and he keeps writing special cases so that a tool call and its result are not separated at the point where he cuts the history.

Native compaction in the Claude API covers both concerns. The `compact_20260112` context edit, used with the beta `compact-2026-01-12`, summarizes the earlier conversation and returns the summary as a typed `compaction` content block. That block slots natively into the conversation, so there is no need to disguise the summary as a user message. The edit also handles tool-use pairing, the matching of `tool_use` blocks with their `tool_result` blocks, across the summary boundary.

Yusuf's Python code still has one job, which is sending the returned `block` back in the conversation:

```python
{"type": "compaction", "content": block.content}
```